To show a tool call's arguments while Claude is still producing them, Python code reads the JSON fragments off the stream opened by `client.messages.stream()`. With eager input streaming enabled on the tool (`"eager_input_streaming": True`), each fragment comes through right away in `event.partial_json`, on events whose type is `"input_json"`. Ordinary prose travels separately, as `event.text` on events of type `"text"`.

```python
with client.messages.stream(model="claude-opus-5-6", max_tokens=64000,
                            tools=tools, messages=messages) as stream:
    for event in stream:
        if event.type == "input_json":
            print(event.partial_json, end="", flush=True)
        elif event.type == "text":
            print(event.text, end="", flush=True)
```